Stepping backward through a list of Claude Managed Agents sessions became possible on June 30, 2026. A client took a cursor from the response and sent it as the `page` parameter on its next call to this endpoint:

```
GET /v1/sessions
```

The response had carried `next_page` before, and the new cursor that pointed to the previous page was `prev_page`.